If a Westlaw Deep Research run fails, the user should get a plain-language account of what went wrong. On a status of 'failed', Claude is told to stop and convey the contents of `error_type` and `failure_reason` while keeping the field names themselves out of the message. A successful run is handled differently: once a check shows status 'complete' with `is_terminal` true, Claude's instruction is to retrieve the report by passing the run's `conversation_id`. Both branches are defined in the polling step of `cocounsel-legal:deep-research`, a skill in the CoCounsel Legal plugin.